When a custom status line and a custom `@` file suggestion command are both completely off in Claude Code, there are two possible causes. One is an untrusted folder, judged by the same workspace trust rule that applies to hooks defined in settings files. The other is `disableAllHooks` in the managed settings that an organization deploys. Either condition switches `statusLine` and `fileSuggestion` off entirely, and Claude Code evaluates this before it considers whether to limit those keys to managed values.